The pager goes off during dinner: customers of an online shop cannot pay, and the on-call engineer, Jonas, does not yet know whether a deploy, a setting or something else is responsible.

Claude Code can investigate a production incident when it is told the symptom and what to examine. Jonas opens a session and writes:

```text
the checkout endpoint started returning 500s an hour ago. check the logs, recent deploys, and config changes, then tell me the most likely cause
```

The prompt has three parts. It describes the symptom and when it began, lists the places to look (logs, recent deploys, config changes), and asks for the most likely cause as the answer. It requests a diagnosis and does not ask for a fix. For another incident, Jonas replaces the endpoint, the error and the timing with the real details.